A new platform engineer at a logistics company is puzzled. The tokens on his team's Claude Code machines are said to work only through a middle hop, yet model calls succeed every day. He asks where the credential that Anthropic accepts actually lives.

It lives in the self-hosted Agent Proxy. When a Claude Code self-hosted runner registers through the proxy, the proxy keeps the Anthropic tokens in memory. These are the runner and session tokens that the Anthropic API accepts directly. As requests pass through, the proxy puts those tokens on requests to some API routes, and model calls are among them.

The runner and its sessions meanwhile hold tokens that work only through an Agent Proxy for their environment. He should still remember that some tokens on the runner also work without the proxy.